A computational chemist has just transferred his projects out of a retired desktop tool. His conversations and figures are all there, but he can no longer send jobs to the department's cluster and suspects the transfer failed. It didn't. When projects from the standalone Claude Science app are added to Claude, they come with their chats and files. Project memory can come too, unless the organization has HIPAA compliance enabled.

Some connections don't carry over and need setting up again, and remote compute, the link to a server or cluster where jobs run, is one of them. He should set that connection up again in Claude Science (beta) in Claude. His admin may need to allow remote compute first, so if he can't set it up, the admin is the person to ask.